**The API took my `completed` result with no `content`, and then Claude called `wait` anyway. Why?**

An empty final result is valid on the Claude API, but it can leave Claude expecting more output, so it might call `wait`, the tool it uses to wait for results from async tool calls. The situation usually arises when a running result (one with `"status": "running"`) already carried the last of the output and there seems to be nothing left to say.

End the call with a final result that has a short line of text:

```json
{
  "type": "tool_result",
  "tool_use_id": "toolu_01",
  "content": "Job 12 has finished."
}
```

There's no need to resend output that the running result delivered.